An identity engineer at a manufacturer has been changing settings by guesswork. Employees are signed out right after signing in to Claude for Intune, the managed version of Claude for iOS for Enterprise organizations using Microsoft Intune, and he can't tell which system is at fault.

Microsoft Entra's logs separate the causes. He opens the Microsoft Entra admin center, goes to "Sign-in logs," then "User sign-ins (non-interactive)," and filters by the application "Claude for Intune (Public)." He then looks for entries whose resource is "Microsoft Mobile Application Management." A failed entry for that resource means the trouble points to admin consent or to a Conditional Access policy. If all entries succeeded, he turns to the Intune app-protection policy, since a policy that doesn't apply to the employee is the most common reason for these sign-outs.